**Q: I run the same report over and over. Is there a way to make Claude Cowork repeat a job without me typing it out each time?**

The feature you want is called scheduled tasks. In Claude Cowork you save a task once, and after that you have two ways to use it. You can run it on demand, whenever you need it, or you can set it to run on a cadence, meaning a recurring schedule. Anthropic's Cowork product guide gives three examples of such a cadence: every Monday morning, every quarter close and every Friday at five.